"Got it," "Almost there" and "Needs re-teaching" are the three categories for sorting student work at the end of a grades 3–5 science lesson. The work being sorted is an explanation of a small phenomenon that is new to the lesson and differs from the investigated one, and students write or give it by applying that day's crosscutting concept (CCC) or disciplinary core idea (DCI). This is the Exit Ticket phase as the science reference of `k12-lesson-plan-creation`, in Anthropic's k12-teacher-skills repository, defines it.